Arjun works for a small publisher and has already stored a press kit with the Files API. He wants his browsing agent to attach that one document to reviewers' submission forms, and he has been downloading it to disk first so the agent can find it by path.

The browser toolset (`browser_toolset_20260801`) in the Anthropic Python SDK lets him name the document instead. `BetaLocalFilePolicy`, the shipped check on `file_upload`, has an `upload_document_ids` parameter: a list of Files API document IDs that the model may attach.

```py
from anthropic.tools.browser import BetaLocalFilePolicy

file_policy = BetaLocalFilePolicy(
    upload_roots=["/task/uploads"],
    upload_document_ids=["file_011CNha8iCJcU1wXNR6q4V8w"],
    download_dir="/task/downloads",
)
```

Arjun substitutes his press kit's ID and passes the policy as `file_policy` to his browser driver. The `file_upload` member must still be enabled in `configs`, backed by a `confirm` approval function, and implemented by the driver.